A learner who has just been given a Coursera resource also gets a view of where to go afterward. The path forward is personalized, built on the learner's professional context and goals, and it is mapped only after the content has been delivered. This follow-up mapping is a function of Learn with Coursera, a plugin in the Claude plugin marketplace that acts as an AI learning advisor.